Improving a prompt for Claude starts with a clear baseline to improve from. The way to get one is to write something deliberately simple first, accepting that it is weak and that its results will probably be poor. Claude Academy's course Claude with Google Cloud's Vertex AI treats that outcome as exactly what you want from this first draft, which its prompt engineering cycle calls the initial prompt.